`slack_workspace_id` is the one required argument of `anthropic_beta_claude_tag_slack_channels`, the data source in the Anthropic Terraform provider that lists Claude Tag's Slack channels. It is a String naming the workspace whose channels are listed. The value must be Slack's own identifier for that workspace, the same one that appears in a channel object as `slack.workspace_id`. It is not the `id` of the workspace object. Slack's workspace identifiers start with `T`, such as `T0123ABCD`.

```hcl
data "anthropic_beta_claude_tag_slack_channels" "example" {
  slack_workspace_id = "T0123ABCD"
}
```